# Pre-launch checklist: a screenshot triage tool on Claude Opus 5.5

The tool receives bug reports with screenshots and returns a written summary. Confirm each item before release.

**Input and output types match the feature.** Claude Opus 5.5 accepts text and images and answers in text. Sending a screenshot with the reporter's description is supported. A feature that expects an annotated picture back is outside the model's output type.

**Recent product details are in the prompt.** June 2026 is both the training data cutoff and the reliable knowledge cutoff of Claude Opus 5.5, the latter being the date through which its knowledge is most extensive and reliable. Include descriptions of anything released afterward.

**Each deployment uses the right model ID.**

- On Amazon Bedrock, use `anthropic.claude-opus-5-5`.
- On Amazon Bedrock (bedrock-runtime), use `global.anthropic.claude-opus-5-5`.
- On Microsoft Foundry, the Claude API or Claude Platform on AWS, use `claude-opus-5-5`.
- On Claude Models on Google Cloud, use `claude-opus-5-5` for both the Google managed and the Anthropic managed option.

A staging environment on the Claude API and a production environment on Amazon Bedrock therefore cannot share one hard-coded string.

**The triage instructions are long enough to cache.** Prompt caching on Claude Opus 5.5 applies only to prompts of 512 tokens or more. Measure the shared instructions before putting cache savings into the budget.

**The speed decision has an owner.** If reviewers find summaries slow to appear, fast mode gives faster output from Claude Opus 5.5. It is sold at premium pricing, so someone should check the current rate and approve it before the tool depends on it.